`inference_geo` specifies where model inference runs for a Claude API request. Anthropic introduced the parameter on February 5, 2026 as its data residency control. One option announced that day was US-only inference, priced at 1.1x. That offer had a condition tied to model age: it covered models released after February 1, 2026.